`organization_data_location_unknown` is a Compliance API error code on a 503 from the project delete and the file delete for the new projects experience. Those calls are `DELETE /v1/compliance/apps/projects/{project_id}` and `DELETE /v1/compliance/apps/chats/files/{claude_file_id}`. The message is "Anthropic cannot establish where an organization's data is stored, so nothing was deleted." Responses with this code always carry `x-should-retry: false`, so the request must not be retried.